**What bridges CopilotKit and a managed agent?**

In Anthropic's personal finance assistant sample (`managed-agents/copilot-kit-ag-ui` in the `anthropics/claude-quickstarts` repository), a user opens a chat thread and watches the answer arrive token by token. CopilotKit renders the chat, while a managed session on the server runs the agent loop. One component ties each thread to its session and streams those replies: the AG-UI adapter for Claude Managed Agents, a product currently in beta.